**Managed Agents environments: REST paths for create, get and list?**

Calling the Claude API over plain HTTP. I need the endpoints and the paging parameters.

**Answer:** Environments in Claude Managed Agents (beta `managed-agents-2026-04-01`) are reusable configuration templates for session containers, and they live under `/v1/environments`:

```
POST /v1/environments         create
GET  /v1/environments         list
GET  /v1/environments/{id}    get one
```

Create and list share a path and differ by HTTP method. To read a single environment, append its ID to the path. The list endpoint is paginated, and its two paging parameters are `limit` and `page`, so a tool that enumerates all of your environments should be prepared to request more than one page.